Halfway through a run, Omar's inventory agent fails over from the primary warehouse API to a backup. He has a second implementation of the stock check under the same name, and Claude has just asked for a stock check in the message he is handling. He wonders which implementation will answer.

The new one will. Omar uses `BetaToolRunner`, the tool runner in the Anthropic TypeScript SDK, created with `betas: ['inline-tools-2026-09-15']`. When a runnable tool (one with a `run` function) goes to `addTools()` and a runnable tool of the same name is already there, the new one replaces it straight away. A call that the model has already made in the current message runs the new tool.

```ts
for await (const message of runner) {
  if (primaryIsDown()) {
    runner.addTools(backupStockTool); // same name as the original
  }
}
```

In general, the model can call an added runnable tool starting from the request that carries its definition.